**My shell script treats exit code 0 from the xlsx skill's `recalc.py` as "workbook is fine." Safe assumption?**

It is not safe. Anthropic's xlsx skill (anthropics/skills on GitHub) explains that its recalculation script exits non-zero in only one case: when the JSON output has an `error` key instead of a `status`, which means nothing was recalculated. A run that completes and finds broken formulas reports a `status` of `errors_found` and still exits 0. The skill therefore says never to treat a clean exit as a clean workbook. Read the JSON and check whether `status` is `success` or `errors_found`.